# Administrator questions about the Claude API's beta Organization endpoints

**Can I find out whether a plugin marketplace will work before connecting it?**
Yes. Two endpoints check whether it would synchronize into claude.ai, and nothing is connected or stored. For a public GitHub repository, call `POST /v1/organizations/plugin_marketplaces/validate_repository`. For a marketplace directory uploaded as a `.zip`, call `POST /v1/organizations/plugin_marketplaces/validate_archive`.

**Where do I see members' progress in Claude Academy?**
`GET /v1/organizations/academy/enrollments` returns the Academy Enrollments of the organization's members. Each covers a single member and a single course.

**How do I see recent deliveries to a telemetry destination?**
A telemetry destination is an OpenTelemetry destination registered for the organization. `GET /v1/organizations/telemetry_destinations/{destination_id}` gives its most recent delivery results together with its configuration and state.

**Which call edits a destination?**
A `POST` to that same path changes its settings, its state or which workspaces it covers.

**What goes away when I delete one?**
`DELETE /v1/organizations/telemetry_destinations/{destination_id}` removes both the destination and its workspace list.

**My repeated test of a destination got status 429. What could cause that?**
`POST /v1/organizations/telemetry_destinations/{destination_id}/test` should be called with 10 seconds between tests of one destination, and an earlier request may get a 429. A script that changes a destination and retests it several times should leave that gap between tests.